The test suite in `tests/` of `anthropics/claude-tag-wif-gateway-sample`, a sample Claude Tag gateway, runs fully offline with no Anthropic dependency:

```bash
.venv/bin/python -m pytest
```

It mints tokens with locally generated throwaway keys. The tests verify that the gateway rejects wrong-audience, bad-signature, expired, wrong-issuer, `alg=none`, unknown-key-id and missing-claim tokens, and that it accepts a valid token against a local JWKS (JSON Web Key Set). `tests/test_issuers.py` covers the accepted issuer list, including a token signed with another issuer's key.